**Q: I'm an engineer, and I keep hearing ABC Legal's CTO quoted about putting the business in a repo. What's his argument?**

Brandon Fuller advises thinking of everything as code: traditional software, and equally prompts, schemas, dispatch rules, notification templates and business configurations. In his words, "Code is just structured text. LLMs are text engines," and "The more of your business you can turn into text in a repo, the more leverage agents give you." From his experience with Claude Managed Agents, he also recommends the pull request as the control surface: "If you want an agent involved in a decision, make the decision look like a pull request." Version control brings line-by-line comments, approval workflows and immutable audit trails, which work with both AI and human review.